A print shop's assistant places batch orders with a supplier, and each order takes minutes to confirm. The developer notices one conversation in which the confirmation was delivered, yet Claude asked to place the same order again. A second run would be billed twice.

The shop uses async tools on the Claude Messages API: the call gets an immediate `tool_result` with `status: "running"`, and the confirmation follows as a late result. In rare cases, Claude calls the same tool again and does not use the late result. When a second run would cost money or change something, the application should make a repeat call safe. For example, the order tool can return the job that is already running, or its stored result if it has finished, without starting the work again.